**Q: What happens in the Small Business plugin's copy button script when clipboard access fails?**

It falls back to selecting the text. The copy block script in the artifact style guide of Anthropic's Small Business plugin has two functions:

```js
function copyBlock(btn) {
  const text = btn.nextElementSibling.textContent;
  const done = () => { btn.textContent = 'Copied'; setTimeout(() => btn.textContent = 'Copy', 1500); };
  if (navigator.clipboard?.writeText) {
    navigator.clipboard.writeText(text).then(done).catch(() => fallbackSelect(btn));
  } else {
    fallbackSelect(btn);
  }
}
function fallbackSelect(btn) {
  const range = document.createRange();
  range.selectNodeContents(btn.nextElementSibling);
  const sel = window.getSelection();
  sel.removeAllRanges();
  sel.addRange(range);
  btn.textContent = 'Selected — press Cmd/Ctrl+C';
}
```

`copyBlock(btn)` passes the text of the `<pre>` that follows the button to `navigator.clipboard.writeText`, and on success the button shows "Copied" for 1500 ms. If the API is missing or the call fails, `fallbackSelect(btn)` selects that text using `document.createRange()` and `window.getSelection()`, then changes the button to "Selected — press Cmd/Ctrl+C".